The product manager for a recipe-planning app has two uses of Claude on Claude Platform on AWS: a tool that staff editors use to check ingredient lists, and a chat feature that paying subscribers use. He'd like both covered by the same beta safeguards and plans to advertise it to subscribers.

Enterprise Frontier Safeguards (EFS) is for an organization's internal use only. The exception is a company that Anthropic approves to offer EFS to its customers. The editors' tool fits today; extending EFS to subscribers depends on that approval.

Because EFS applies to every request to every model in a workspace where it's on, he keeps the two kinds of traffic in separate workspaces and turns it on only for the editors' one. If approval comes, different Access Transparency rules apply in the organization that carries customers' traffic.